**One delivery, followed from arrival to outcome**

Picture a single `external_key.failed` event, which reports that your key management service keeps refusing a customer-managed encryption key. Anthropic sends it to your organization webhook endpoint (beta on the Claude API). What happens next depends on your handler.

**Arrival.** The request has `webhook-id`, `webhook-timestamp`, and `webhook-signature` headers, as the Standard Webhooks specification defines. The handler passes the delivery and the endpoint's signing secret to a Standard Webhooks library, and any such library will do. Nothing in the event is believed until the signature verifies.

**The five-second window.** The handler must answer with some `2xx` status within 5 seconds. Slow jobs, such as investigating the key, run after the response.

**The repeat check.** Before acting, the handler looks up the `webhook-id` value, which equals the event's `id`, among events it has already processed. An endpoint might be sent the same event more than once, and a match means this one is a duplicate.

**Possible outcomes:**

| Handler's behavior | Result |
| --- | --- |
| `2xx` within 5 seconds | The attempt succeeds |
| Another status, or no response in time | The attempt fails; Anthropic retries a few times over the next few minutes |
| Failure on every attempt | Anthropic drops the event |
| A `3xx` redirect | Anthropic disables the endpoint |

Disabling also follows when deliveries keep failing or when the URL resolves to a non-public IP address. Drops, disabling, and events skipped for a disabled endpoint all happen without notice from Anthropic. Retries cover only minutes, so a short outage can be enough to lose an event.